**Q: How long is Claude Academy's "Introduction to Claude Cowork" course, and what's in it?**

The course takes 2.5 hours and has 1 quiz. It has four parts:

- **Meet Claude Cowork** (4 lessons): what Cowork is, setup, and a first end-to-end task.
- **Make Claude Cowork yours** (4 lessons): global instructions, projects, skills, and plugins.
- **Use Claude wherever you work** (2 lessons): Claude in Chrome and the Claude add-ins for Word, Excel, PowerPoint, and Outlook.
- **Sharing and safety in Claude Cowork** (4 lessons): reviewing plans and outputs, validating skills, and sharing plugins and workflows with your team.

It requires a paid Claude plan (Pro, Max, Team, or Enterprise), plus the Claude desktop app for lessons on folders on your computer.